**Overriding Claude Code's default permission mode for one session**

*My settings file has Claude Code defaulting to `acceptEdits`. Can I run a single session in plan mode without editing the file?*

Yes, use the `--permission-mode` flag. It wins over the `permissions.defaultMode` setting, but only for the session you launch with it, so your saved default is left untouched:

```bash
claude --permission-mode plan
```

For `bypassPermissions` specifically, there's an equivalent flag, `--dangerously-skip-permissions`, which likewise takes precedence over `permissions.defaultMode` for that one session. Be aware that if `permissions.disableBypassPermissionsMode` is set to `"disable"`, Claude Code ignores `--dangerously-skip-permissions` and opens the session in a different permission mode. Whichever mode you pick, `deny` rules continue to block the calls they match.